**Custodian data in the portfolio-rebalance-review skill**

Anthropic's Claude for Financial Advisors plugin includes a skill named portfolio-rebalance-review, which gives Claude specific instructions for cases where a custodian supplies the data. A custodian knows accounts and their owners, but it has no notion of a household. Claude's first job is therefore to find which accounts belong to the household, following the plugin's rule file `partials/rules/account-only-systems.md`, before it pulls anything else.

When the custodian is the routed system, meaning the one the review pulls from, it provides three kinds of information. Positions give the holdings, each with a quantity and a market value. Tax lots give per-lot cost, holding period and unrealized gain/loss, which support the split between short-term and long-term. Registration type gives each account's tax status: individual, joint and trust registrations are taxable, while IRA, rollover IRA, Roth IRA, 401(k) and other retirement registrations are tax-advantaged. If a registration indicates neither, the status is unknown and Claude is told to say so.

Presentation has rules as well. Every figure shows its as-of date, and every household total carries a note beside it that it covers the custodian's accounts only.

One thing a custodian cannot supply is a sleeve, the asset-class bucket used to compare an allocation with its target. Its broad security type is not a sleeve, and Claude must never map one to the other. Sleeves come from the investment policy statement (IPS), the model portfolio or the advisor. With the custodian as the only source and neither an IPS nor a sleeve mapping on file, the skill's data-sanity gate returns `BLOCKING` for missing sleeve tags, which is the gate working correctly. Claude then asks for the target allocation and a sleeve mapping, or the IPS, and calculates no drift, even as a what-if, until the mapping or the IPS arrives.